**Q: I work in governance. If Claude writes the spec, where does policy get enforced, and what audit trail does the AI-native SDLC playbook leave?**

Policy is applied at writing time. In the requirements and design play of Claude Academy's AI-native SDLC playbook, the organization's policies exist as skills, and Claude reads the live policy and applies those skills as constraints while it produces the spec. Conflicts surface then instead of in a review weeks later.

For the trail, three things are logged in version control: the spec, the prompt that produced it, and the skill versions in force. Accountability stays with people. The product owner signs off on the spec and routes each flagged concern to its named policy owner.